**`Button`, `Input` and `Select` in a Claude Code mod**

`Button`, `Input` and `Select` are the controls among the elements that a Claude Code mod draws its interface from. They are the elements that take input from the user. The user presses Tab to move from one control to another and uses whichever one has the focus. A `Button` runs its `onPress` callback, and an `Input` is a text field that runs `onSubmit` when the user presses Enter.